**Q: Am I right that in Anthropic's setup Claude can't sign off on its own SQL, even for a simple query?**

You are. The warehouse skill skeleton in Anthropic's June 3, 2026 self-service analytics article marks adversarial SQL review as "MANDATORY". Claude is told to spawn the SQL-reviewer sub-agent, shown as the placeholder `[sql-reviewer]`, for every query before giving the final answer. Blocking findings must be fixed and then re-reviewed, and the instruction ends with "do not self-certify". The article also reports a cost for this kind of check. Anthropic found that a Claude skill that aggressively challenges the assumptions behind a potential final answer raised accuracy by 6% within its eval set, with 32% more tokens and 72% higher latency.